Agents for Amazon Bedrock, in preview when Anthropic described it in September 2023, lets Claude take on a more expanded role as an agent. According to Anthropic's announcement, Claude in this role can understand user requests, break complex tasks into multiple steps, carry on conversations to collect additional details, look up information, and take actions to fulfill requests. The feature belongs to Amazon Bedrock, the fully managed service that gives Amazon Web Services customers access to foundation models.